A travel agent on Claude Ultra made an itinerary page that connects to another website. When she tries to send it to a client's address, the menu tells her it can't be shared that way, although yesterday's packing-list doc went through without trouble.

Email invitations to Claude artifacts, in beta on Pro, Max, Ultra, Team and Enterprise plans, aren't available for every artifact. Two kinds are excluded:

- Artifacts that connect to other websites.
- Artifacts with an uploaded file that's still being checked or didn't pass the check.

Her itinerary falls in the first category. The artifact's "Share" menu says when one of these restrictions applies, so opening the artifact and clicking "Share" is the way to see whether an invitation is possible.